A freelance translator named Jonas has been pasting a paragraph about his clients and style into every new Claude chat, since his previous AI service knew all of it and Claude doesn't yet. Claude's memory import replaces that habit. His account shows Memory in Settings > Capabilities, so he's on the legacy memory experience, where the import takes three steps on the web or Claude Desktop:

1. In his current AI service, he sends an export prompt that makes it list its memories of him.
2. In Claude, he opens the import flow.
3. He pastes the exported text into the text box and clicks "Add to memory."

Imports aren't currently available for Enterprise plans on legacy memory. The feature is experimental, and Claude may not always incorporate imported memories successfully.